Prompts and routing code in a blueprint-archiving service all refer to `s3_upload`. After the developer moves the function into a Java class named `S3Upload`, the calls coming from Claude read `s3upload`. She considers renaming the class to something awkward just to get the underscore back.

No rename is needed. The Anthropic Java SDK builds a tool's name from the simple class name and adds no underscore before an uppercase letter that follows a digit, which explains `s3upload`. Annotating the class with `@JsonTypeName` replaces the automatic name:

```java
@JsonTypeName("s3_upload")
static class S3Upload {
    public String fileName;
}
```

The SDK takes the annotation's value as written, so spelling, case and underscores are up to the developer. After `addTool(S3Upload.class)` on the beta `MessageCreateParams` builder, Claude's calls carry `s3_upload`, and `toolUseBlock.name()` returns the same string.